**Q: What does a workload need before "try cheap, escalate on failure" makes sense with Claude's effort setting?**

It needs a checkable outcome and some tolerance for delay. Effort controls how much thinking, tool calling, and self-verification the model does. When you can verify results, running every task at low effort and re-running only the failures at higher effort is cheaper than a fixed setting, as Anthropic computed for Claude Opus 5.5 on a SWE-bench Pro subset. The first condition is a failure signal, such as tests. If your checker approves bad work, those failures slip through without a re-run. The second is latency: each task that fails the first pass takes two runs' worth of wall-clock time.